**Testing tips in the command-development skill**

The command-development skill of the plugin-dev plugin recommends, in its development tips, testing a Claude Code plugin command with the plugin installed. The suggested steps are to change into the plugin's directory and run the command with arguments:

```bash
cd /path/to/plugin
claude /command-name args
```

It also advises running the same command from different working directories, for example:

```bash
cd /tmp && claude /command-name
cd /other/project && claude /command-name
```